**From template to click: how actions run in the email-agent demo**

The email-agent demo in Anthropic's `anthropics/claude-agent-sdk-demos` repository is an email client powered by Claude. It is meant for local development only and should not be deployed to production. Its action-creator skill writes action templates: TypeScript files in `agent/custom_scripts/actions/` that define reusable email operations, such as sending a payment reminder or archiving old newsletters.

Creating a template does not cause anything to happen. The operation still needs concrete values, and it still needs a person to start it. The agent provides the values by making an action instance, which is a template paired with parameters that fit the user's situation. The user provides the start signal by clicking a button in the chat, and the action then executes with the parameters already filled in.

The skill divides this path into five steps:

1. **Agent discovers template.** During conversation, the agent reads the available actions.
2. **Agent creates instance.** It supplies specific parameters for the user's situation.
3. **User sees button.** The instance appears in chat as a clickable button.
4. **User clicks.** The action executes with the pre-filled parameters.
5. **Result appears.** A success or failure message is shown in chat.

The first two steps belong to the agent, and execution waits until the fourth. This is what separates actions from the demo's listeners: actions are user-triggered, while listeners are event-triggered and automatic.

The skill leaves the deeper detail to another document. It names `ACTIONS_SPEC.md`, in the project root, as the full specification. That file covers the complete type definitions, the ActionsManager implementation, the WebSocket protocol, frontend integration, advanced examples, and logging and the audit trail.